# Decision guide: Claude for M365 on the web or on the desktop

Where a person runs the Claude for M365 add-in affects how chat history and the Claude sign-in persist, because both live in storage on the device.

**If past conversations need to stay available,** do not depend on Office on the web. The add-in runs there inside a cross-origin frame, and browsers handle its storage as third-party. Controls such as tracking prevention and third-party cookie blocking partition or evict it, and browsers evict it on a schedule of their own. History on the web is temporary.

**If the browser is restricted, is Safari, or runs privately,** expect repeated sign-in prompts in Office on the web. A setting or policy that blocks third-party cookies or site data is likely to prevent the sign-in from being saved. Safari holds an embedded site's storage only until it quits, so quitting is likely to drop the sign-in. Closing a private window is likely to have the same result.

**If the person uses a Mac,** the store is split by Office app. Each app has its own sandbox container, so the histories of Excel, Word, PowerPoint, and Outlook always stay separate. Within a container is one folder per address that serves an add-in, holding that address's LocalStorage SQLite file and an IndexedDB folder with a SQLite file for each database.

**If the person uses Windows with several Office accounts,** the store is split by the signed-in Office account. When history seems to vanish, look at that account before anything else. Signing back in to the original account brings the conversations back, and no files need copying or repair.